# Questions and answers: tool definitions in the Anthropic Python SDK

**Do I have to write a JSON schema by hand?**
No. Import the decorator with `from anthropic import beta_tool` and place `@beta_tool` on a Python function. It derives the schema from the arguments and the docstring.

**What does the generated definition look like?**
Take `def sum(left: int, right: int) -> str:`, which ends in `return str(left + right)`. Its docstring opens with "Adds two integers together." and describes both arguments under `Args:`. The decorator produces:

```json
{
  "name": "sum",
  "description": "Adds two integers together.",
  "input_schema": {
    "additionalProperties": false,
    "properties": {
      "left": {
        "description": "The first integer to add.",
        "title": "Left",
        "type": "integer"
      },
      "right": {
        "description": "The second integer to add.",
        "title": "Right",
        "type": "integer"
      }
    },
    "required": ["left", "right"],
    "type": "object"
  }
}
```

**What changes with the async client?**
Swap `@beta_tool` for `@beta_async_tool` and write the function as `async def`.

**What calls the function once it is defined?**
The tool runner can do so. Pass `tools=[sum]` to `client.beta.messages.tool_runner()` along with `max_tokens`, `messages` and a model such as `claude-sonnet-5-6`, then loop with `for message in runner:`. The returned `BetaToolRunner` yields one new `BetaMessage` per API call.

**Can the tool list be swapped while the runner is working?**
Only when the runner was created with `thread=False`, and the same restriction covers `system`. A default runner stores its conversation in a message thread. With `thread=False`, every request carries the whole history instead.